**Vault details or credential metadata: choosing the read**

An admin page for Claude Managed Agents (beta) might show a vault at the top and one selected secret below it. Filling the top part takes the vault's own details, fetched with `GET /v1/vaults/{vault_id}`. The lower part takes the metadata of the selected credential, fetched with `GET /v1/vaults/{vault_id}/credentials/{credential_id}`. The shorter request is called GetVault and the longer one GetCredential. A credential here means a single secret stored inside the vault.